Sensitivity label blocking is a Claude feature that blocks files and email according to their Microsoft Purview sensitivity label. Anthropic announced in the Claude changelog that it had become generally available on the Enterprise plan. The changelog entry carries the title "Block files and email by sensitivity label, now generally available" and lists the product as Claude and the account type as Enterprise. The blocking works on a best-effort basis.